A developer paying for Claude API replies that run longer than the application needs should fix the problem in the prompt. Lowering `max_tokens` only truncates the reply, since that cap is never shown to the model. The lever that reduces visible output tokens is an exact description of the output shape, preferably paired with an example that shows what a finished response looks like.